`ChatPrivilege`, imported from `@zoom/videosdk`, names the chat permission levels in the Zoom Video SDK for Web, and `chatClient.getPrivilege()` returns the current one. `ChatPrivilege.All` permits chatting to everyone and privately. `ChatPrivilege.NoOne` means chat cannot be sent. `ChatPrivilege.EveryonePublicly` permits messages to everyone only, with no private messages.

```javascript
import { ChatPrivilege } from '@zoom/videosdk';

const privilege = chatClient.getPrivilege();

switch (privilege) {
  case ChatPrivilege.All:
    break;
  case ChatPrivilege.NoOne:
    break;
  case ChatPrivilege.EveryonePublicly:
    break;
}
```